**The limit of the `Edit|Write` matcher**

`Edit|Write` is a Claude Code hook matcher that makes a hook run on file edits and writes. It has a gap: the hook does not fire when a shell command rewrites the file. A policy enforced only by such a hook can therefore be missed, which is why the same policy script should also run as a required check on every pull request.

```json
{
  "matcher": "Edit|Write",
  "hooks": [
    { "type": "command",
      "command": "${CLAUDE_PROJECT_DIR}/.claude/hooks/api-policy.sh",
      "args": [] }
  ]
}
```